**The three core primitives of an MCP server**

A Model Context Protocol (MCP) server has three core primitives: tools, resources and prompts. A different part of the application stack controls each one. Tools are model-controlled, so Claude decides when to call them. Resources are app-controlled, so your application code decides when to fetch their data and what to do with it. Prompts are user-controlled, so the person using the app decides when to trigger these predefined workflows.